A junior equity analyst has an annual report page made up of four charts, and she has been squinting at bars and typing the numbers into a spreadsheet before doing any comparison. Claude can take over much of that reading. It works with charts, graphs and whole slide decks, and it answers fairly detailed questions about them.

A Claude Cookbook recipe published March 3, 2024, whose Python code calls `claude-sonnet-5-5` through the Claude API, shows three kinds of question on a PDF page from Carvana's 2021 annual report. Claude read a value off a chart (2020 revenue of $5,587 million), computed a difference between years (311 − 4 = 307 added markets), and divided one charted metric by another (about $19,455 of revenue per retail unit in 2016). The recipe warns that the division question occasionally comes out wrong because of arithmetic slips, and it suggests giving Claude a calculator tool.